The advisor tool has its own `model` field, and the Claude Messages API checks it when a request uses async tools. If that model doesn't support them, the result is the 400 error `cannot be used as an advisor in a request that uses async tools`. Set `model` to an advisor model that supports async tools, or remove the advisor tool from `tools`. With thinking blocks in `messages`, either edit can fail the prefix check. Removal has further conditions, which the advisor tool page covers under Multi-turn conversations.